**Q: With Claude's memory tool, Anthropic stores the memories on its side, doesn't it?**

No, the memory tool is client-side. Claude asks to `view` and `create` files under `/memories`, and your code decides where those files land. The tool is generally available, according to the Building blocks workshop README in `anthropics/cwc-workshops`.

The program `06_memory.py` shows this with two sessions. Session 1 is a Saturday debrief. Session 2 takes place a week later in a brand-new conversation and reads what session 1 wrote. The files sit in `./sutro_memories/`, and the API kept none of it. Watch the `memory.` lines in session 2, then look in that folder. The script wipes and recreates `./sutro_memories/` on every run, on purpose.